**Recovery periods in AWS Secrets Manager and Azure Key Vault**

AWS Secrets Manager and Azure Key Vault both let you recover a deleted secret until its recovery period ends. For a self-hosted Claude Managed Agents server that keeps vault credential secrets in one of them, archiving or deleting a credential doesn't remove the secret at once. It can remain for as long as the secret manager keeps deleted secrets.